After a Kubernetes cluster rotates its service account signing key, pasted keys go stale and Claude API token exchanges through Workload Identity Federation (WIF) are rejected with a signature error. The rotation is uncommon and typically tied to a cluster upgrade, but the failures last until the developer updates the issuer. From within the cluster, run:

```bash
kubectl get --raw /openid/v1/jwks
```

The output arrives wrapped as `{"keys": [...]}`. Only what is inside that array goes into `jwks.keys` of the federation issuer, whose JWKS type in this arrangement is `inline`.